Screenshotting rendered HTML, capturing it at different viewport sizes and testing interactive elements can all happen automatically inside an agent's workflow. Anthropic, in "Building agents with the Claude Agent SDK" (September 2025), says this visual feedback loop, which lets a model inspect how its output looks, can be automated with a Model Context Protocol (MCP) server like Playwright.